A secondhand-furniture marketplace wants automatic descriptions of sellers' photos. Uploads arrive as a mix of phone snapshots, screenshots and web graphics, and the developer wonders whether everything must be converted into a single format first.

Vision in the Claude Messages API handles this: Claude can read text and images together in a request. Four media types are supported: `image/jpeg`, `image/png`, `image/gif` and `image/webp`. Files already in one of those formats need no format conversion.

An image can be delivered in two ways, chosen by the `type` of the image block's `source`. With `base64`, the request carries the encoded file in `data` along with its `media_type`. With `url`, the request holds the image's address. Either kind of `image` block goes in the `user` message's `content` array, next to a `text` block with the question, for example in a call to `claude-opus-5-6`.